**Post-incident review: a morning without new workspaces**

*Context.* The organization uses Enterprise Frontier Safeguards (EFS), in beta on Claude Platform, and manages its **Policy for new workspaces** in the Claude Console.

*What happened.* An administrator edited the policy in two ways. Under **Who reviews flagged cases?**, which lets a policy require Anthropic Human Review to be on or to be off, she required it off. She also added a requirement for a customer-managed key. The key existed in the company's key management service, but nobody had registered it with Anthropic under **Encryption keys**. A product team then found it couldn't create a workspace that keeps Sealed Safety Data, the encrypted prompts, responses, and model reasoning that EFS sends to storage.

*Why.* A policy may require customer-owned storage or a customer-managed key, or it may name a specific bucket or key. Each of those depends on the resource being in place already. With a required key unregistered or a required bucket not yet added, no one can create such a workspace. Anthropic refuses any create or change request that breaks the policy.

*What wasn't affected.* Existing workspaces kept their settings, because a policy applies to new workspaces only.

*Fix.* The administrator registered the key, and the product team selected it while creating the workspace, having read the limitations first because attaching a key is permanent.

*Follow-up actions.*

1. Register keys and add buckets before a policy requires them.
2. List the older workspaces that should use EFS, and turn it on for each one individually, since editing the policy won't move them.